A `user.tool_confirmation` event in Claude Managed Agents carries your decision on a tool call that is waiting for approval, either because the tool's permission policy is `always_ask` or because the server paused the call under `auto`. Its `tool_use_id` field takes the ID of the event that triggered the wait. Such event IDs begin with `sevt_`. An ID with the `toolu_` prefix does not belong in this field.

```json
{ "type": "user.tool_confirmation", "tool_use_id": "sevt_abc123", "result": "allow" }
```